**`initialize`, `delegate` and `joinSession` on `videoSDK`**

`videoSDK.initialize(with:)`, `videoSDK.delegate` and `videoSDK.joinSession` make up the middle of the Zoom plugin's Swift example for joining a Zoom Video SDK session on macOS. Initialization uses `initParams`, and the delegate is set to `self`. Both happen before the join, which passes the session name, the user name and the previously fetched video token.

```swift
try videoSDK.initialize(with: initParams)
videoSDK.delegate = self

try videoSDK.joinSession(
  sessionName: sessionName,
  userName: userName,
  token: token
)
```